No network access, and nothing published, reported or sent to anyone on the user's behalf: both must be true at the end of stage 2 of the Claude Security plugin's attack-surface-analysis pipeline. The written outputs, `findings/`, `inventory.md` and `handoff.md`, stay on local disk and follow the layout in `SKILL.md`. The report arrives as the final message, and the results carry the pin supplied in the starting instructions. These items are among the conditions on the "Done when" checklist of the Early Reachability Audit.